Professor Adeyemi sits on a curriculum committee and is skeptical. If software writes the first version of a motion, she asks, what is left for a clinic student to learn?

The draft skill in the legal-clinic plugin, part of Anthropic's claude-for-legal repository, states its reasoning directly. According to the skill, students spend enormous time on first drafts of documents where the educational value is in the analysis and strategy, not in formatting a caption or writing "Dear Judge." It therefore produces the first draft from case notes and practice-area templates "so the student's time goes to the thinking."

The student still has work to do on every document. The skill treats each draft as a starting point that the student analyzes and revises, and the professor reviews it before anything goes anywhere.